**Declaring a pinned model's capabilities in Claude Code**

Declaring a pinned model's capabilities is an option available on a cloud provider connection. It keeps Claude Code's model capability assumptions constant across version upgrades. Those assumptions cover adaptive reasoning, the effort parameter, and the context window, and they fall to defaults when the installed version doesn't recognize a model ID. On such a connection, the declaration can be used instead of the other two approaches: routing Anthropic model IDs at the organization's LLM gateway, or adding a `modelOverrides` entry that maps the Anthropic model ID to an alias.